"Defenses and thresholds" is a section of the memo generated by the infringement-triage skill in Anthropic's ip-legal plugin (claude-for-legal repository). Its contents are specific to the mode, meaning trademark, copyright, patent or trade secret. The items listed in the template are the dilution fame threshold, the registration prerequisite, the § 512 safe harbor, invalidity, inequitable conduct, preemption, reverse engineering, consent, license, laches and the statute of limitations. Claude is told to flag each.